**A 403 while gathering old drafts**

A board game publisher drafts rulebooks in claude.ai. A developer wants one script to collect the conversations, uploads, and project workspaces for a cancelled title, then remove the clutter. The key that reads his activity events returns a 403 with this message:

```
Missing required scopes. Got: ['read:compliance_activities'] Needed one of: ['read:compliance_user_data', 'read:org_audit']
```

The key has the wrong scope for content. Through the Compliance API, claude.ai chats, files, and projects are retrieved with a Compliance Access Key that has `read:compliance_user_data`. Deleting them uses a separate scope, `delete:compliance_user_data`, so a script doing both jobs should carry both.

A primary owner or organization owner creates the key on the API settings page in claude.ai (**API** under **Organization settings**). A Console Admin API key won't substitute, because within the Compliance API it works only with the Activity Feed and Safety Cases.